**Paging through a long MCP skill listing**

A client reading a multi-page list of Agent Skills from a Model Context Protocol server never has to join one skill's files from two pages, because every entry arrives whole with its complete `resources` set. Moving between pages works as it does for MCP's base list methods. If a result supplies a `nextCursor` value, the client sends it back in the optional `cursor` of its next request. The Skills Extension proposal SEP-2640, dated 2026-04-23 and kept as a Final historical record, specifies this pagination for the `skills/list` method.